**Code review: switching a Google Cloud agent from Claude Opus 5.5 to Claude Opus 5.6**

The pull request moves an agent on Claude Models on Google Cloud (Google managed) to Claude Opus 5.6. The agent uses strict tool calls. The change also adds this field to each Messages API request:

```json
{
  "speed": "fast"
}
```

**Comment 1, on the new field.** This is the right way to request fast mode for Claude Opus 5.6. Faster output comes at premium pricing, and on the Google managed offering the prices are set by Google Cloud. Please confirm that the budget owner has seen them. The Anthropic managed offering on Google Cloud has fast mode for this model too.

**Comment 2, on conversation edits (blocking).** The agent swaps its tool list partway through a conversation and rewrites earlier messages. Code built for Claude Opus 5.5 can break on Claude Opus 5.6 when it edits a conversation's system prompt, tools, or earlier messages. Go through the Claude Opus 5.6 migration checklist before merging.

**Comment 3, on stop reasons (blocking).** Nothing handles `schema_enforcement_failed`. Models later than Claude 5.5 can, rarely, stop a response with it when structured outputs or strict tool calls are in use, and it means the output failed to match the schema. Add handling and upgrade the SDK ahead of the model change.

**Comment 4, on retention.** Claude Opus 5.6 needs 30-day data retention unless the organization is eligible for zero data retention (ZDR) on this model. Organizations on ZDR or on a cloud platform should verify that they meet the requirement. We run on a cloud platform, so record the result of that check.